"Plan next month's batches," types a brewer, and the brewery's software makes three API calls to `claude-opus-5-6` before an answer appears. The developer needs one token allowance for that whole exchange instead of a fresh one per call.

A task budget has that scope. It is a beta Claude API feature, set in `output_config.task_budget` with the header `task-budgets-2026-03-13`, and it covers one agentic turn: everything Claude does in response to a user message carrying no tool results. Messages containing `tool_result` blocks continue the turn.

Anthropic's worked example has the same three-request shape. The first request carries the user message, and the next two each resend the history with a tool result appended. One countdown runs through them, from 100,000 to about 95,000, 88,200 and 81,000.

A later message without tool results starts a new turn with a fresh budget, though today earlier history still counts while it remains in context.